Owen ships firmware and keeps long-lived release branches alongside the default branch. He has already required approvals on the default branch in preparation for Claude committing to pull requests. What he cares about now is that the release branches stay guarded and that their commit history remains intact.

PR Steward pushes commits to pull requests in repositories where it's on, so the branch rule work before enabling it goes beyond the default branch. In GitHub, add rules to any other branch that should be protected from PR Steward's pushes. For branches whose history should be kept, block force pushes.

Owen, who has admin access to the repository, adds rules to each release branch and blocks force pushes on them. He finishes this before turning PR Steward on.